**`expires_at` and its neighbor `id`**

`expires_at` is a timestamp that the Claude Messages API returns in the response's `container` object when a request runs Agent Skills through the code execution tool. It describes the container, the code execution environment in which the Skills ran. The same object holds `id`, which identifies that container and can be sent in a later request's `container` parameter to reuse it. A developer reads both from the response, as in this Python SDK code:

```python
print(response.container.id)
print(response.container.expires_at)
```